Alerts built on the Compliance API don't provide enough monitoring for a Claude Enterprise MCP tunnel by themselves. An organization also needs to confirm that the certificate authorities (CAs) listed for the tunnel match the ones that its deployments use. To do so, it collects the CA fingerprint from every install, both after setup and at scheduled intervals, and checks the results against the **Certificates** list on the tunnel's page.